A QA tester is about to feed junk text files through the healthcare plugin's contracts engine to see what breaks. The same laptop holds the real findings from last week's supplier agreements, and he doesn't want test rows mixed in with them.

The contracts `verify` skill in anthropics/healthcare gives a firm rule: never drive tests against the live database. For throwaway runs, he points the `CLAUDE_HEALTHCARE_DATA` environment variable at a scratch location instead.

The value must be a parent directory, because the documents server (the local MCP server that is the contracts engine) appends `documents/` to whatever path it is given. So he sets the variable to the scratch folder itself, and the server uses the `documents/` subdirectory beneath it. The live database, `~/.claude/data/healthcare/documents/data.sqlite`, is shared across checkouts and stays out of his tests.